**Sonnet 4.6 via Amazon Bedrock: covered for adaptive thinking?**

*It works for me on the Claude API, so I assume Amazon Bedrock has the same model list.*

The lists differ, and Claude Sonnet 4.6 isn't on this one. On Amazon Bedrock, adaptive thinking (where Claude decides per request whether to think and how much) is available through the Messages API on:

| Family | Versions |
| --- | --- |
| Claude Fable | 5.1, 5 |
| Claude Mythos | 5.1, 5 |
| Claude Opus | 5.5, 5, 4.8, 4.7 |
| Claude Sonnet | 5.5, 5 |
| Claude Haiku | 5.5 |

Managed Agents isn't listed for Amazon Bedrock. Note that Amazon Bedrock (bedrock-runtime) is a separate platform entry with its own model list, and that list does include Claude Sonnet 4.6.